An online marketplace tags millions of product listings with short tool-calling requests. Because each listing is tiny, the developer suspects that fixed overhead matters and wants to compare models and settings.

Part of that overhead is the tool use system prompt, which the Claude API adds automatically to any request that uses `tools`. Its size depends on the model and on `tool_choice`. With at least one tool provided:

| Model | `auto` or `none` | `any` or `tool` |
| --- | --- | --- |
| Claude Opus 5 | 286 | 406 |
| Claude Haiku 5.5 | 286 | 406 |
| Claude Opus 4.8 | 290 | 410 |
| Claude Sonnet 5 | 354 | 474 |
| Claude Opus 4.7 | 675 | 804 |

Claude Opus 4.7 carries the largest prompt of the five. Switching to `any` or `tool` adds 129 tokens there and 120 on the other four. These tokens come on top of the listing text, tool definitions and output.